Any single card transaction above 500, measured in the business's own currency, gets called out in the report from Anthropic's business-pulse skill (Small Business plugin). That check and the week's spending total both rest on Ramp's `ramp_get_transactions`, while the Ramp balance comes from a read-only call, `ramp_get_ramp_business_account_balance`. To tally expenses that lack receipts and to see card spend in Expensify, the skill relies on Expensify's `Search`, also read-only. All of this forms the Card spend section, which needs a Ramp or Expensify connection.